**Q: If a company sells an asset at a profit, that gain counts toward operating EBITDA in a datapack-builder workbook, doesn't it?**

No, it is left out. The datapack-builder skill in Anthropic's investment-banking plugin excludes both gains and losses on asset sales from operating EBITDA. Impairment charges, which are write-downs of asset value, get a conditional rule: they are removed if truly non-recurring. In either case the data pack should document which assets were sold or impaired and why. The skill adds one further step, which is to adjust revenue if those assets generated operating income.